**Is Claude 3 Haiku still a usable fallback?**

*Our failover config lists `claude-3-haiku-20240307`, `claude-3-5-haiku-20241022` and `claude-3-7-sonnet-20250219`. I believed at least the oldest Haiku was still around.*

All three are retired on Anthropic-operated platforms such as the Claude API, so requests to them fail and they can't serve as fallbacks there.

`claude-3-7-sonnet-20250219` was deprecated on October 28, 2025, and `claude-3-5-haiku-20241022` on December 19, 2025. Both were retired on the same day, February 19, 2026. `claude-3-haiku-20240307` did outlast them, but only by two months: it was deprecated on February 19, 2026 and retired on April 20, 2026.

Replace the entries with active (fully supported) models, for example `claude-haiku-5-5` or `claude-sonnet-5-6`. Partner-operated platforms such as Amazon Bedrock run their own retirement schedules.